The plugin-dev frontmatter reference offers best practices for `argument-hint`, the field that documents a Claude Code slash command's expected arguments. Each argument goes in square brackets with a descriptive name rather than `arg1` or `arg2`. Optional versus required arguments are indicated in the description. The hint stays concise but clear, and its order matches the positional arguments (`$1`, `$2`, `$3`) in the prompt.

```yaml
---
description: Deploy to environment
argument-hint: [app-name] [environment] [version]
---

Deploy $1 to $2 using version $3...
```